Claude Opus 4.8 (`claude-opus-4-8`) arrived on May 28, 2026 with two changes that matter for prompt caching. The first concerned size: the minimum cacheable prompt length, meaning the shortest prompt that can be cached, was 1,024 tokens, which was lower than on Claude Opus 4.7. The second concerned instructions: the model accepted mid-conversation system messages, which are `role: "system"` messages placed after a user turn in the `messages` array, subject to placement rules. These preserved prompt cache hits when instructions changed during a long-running session.